**Questions and answers about Caylent and Caylent Accelerate**

*What held Caylent back before Accelerate existed?*
Scoping was one limit for the AWS consultancy. A cloud migration assessment has to map application and server dependencies, and for a mid-sized environment that analysis took months before a single server moved. The Caylent team said that human bandwidth "set a hard ceiling on how many engagements we could accurately scope."

*What is Accelerate built on?*
Caylent Accelerate, the company's agentic delivery system, now runs on the Claude Agent SDK, a collection of tools for building agents on top of Claude Code. It began on a homegrown harness. That first version proved the concept, but its custom orchestration code was brittle, difficult to maintain and slow to extend. The rebuild adopted the agent loop and tool infrastructure that power Claude Code.

*Where does customer data go when Accelerate runs?*
It stays in the customer's AWS account. Nothing transits to external systems, customer data is not used for model training, and every AI-assisted action is captured in an AWS CloudTrail audit log.

*How does Caylent use Claude itself?*
"Caylent runs on Claude," said Randall Hunt, the company's Chief Technology Officer. He said Caylent had deployed Claude Enterprise company-wide and made Claude Code its engineers' primary development tooling. He added that Claude Tag was already instrumented in several workstreams across departments, and that Caylent's global context management and autonomous backlog development systems were built entirely on Claude models.

*How does that internal experience reach customers?*
Hunt named two routes: Caylent Accelerate and ACE, Caylent's Anthropic consulting division. "We put these same patterns to work for our customers," he said of the two.